Claude was compared with GPT-4o in Semgrep's own model evaluations, where GPT-4o had been the previous top-performing model. According to Anthropic's case study of the cybersecurity company, Claude came out ahead on two of Semgrep's most important evals. It outperformed GPT-4o by 16% in false positive detection, which means spotting security alerts that are not real issues, and by 17% in component tagging. The case study does not attach a Claude version to these two numbers, though it names Claude 3.7 Sonnet when discussing the evaluations.